**`stop_details` in Go SDK message responses**

`stop_details` is a structured field on message responses that the Anthropic Go SDK (`anthropic-sdk-go`) added in version 1.29.0, released 2026-04-01. Its beta form later changed: version 2.27.0 (2026-12-22) made `stop_details` a union in the beta types, so Go code using those types should check its type before reading a refusal's fields.